# On-call guide: reading a held token record in Linked billing

Anthropic's full refresh sample for Linked billing (Claude Platform OAuth, in beta) raises `RefreshOnHoldError` when a customer's refresh token must not be sent again. C#, Java and PHP call it `RefreshOnHoldException`. Every later call for that customer fails as well, and the stored record explains the hold. In Python the two fields are:

```python
on_hold: bool = False
hold_reason: str | None = None  # "lost" or "invalid_grant"
```

**Start with the error object.** If it carries `new_tokens` (`newTokens` in TypeScript, Java and PHP; `NewTokens` in C# and Go), only the write to your secret store failed. Store those tokens.

**Reason `invalid_grant`.** The token is unusable for now, and `auth.claude.com` doesn't say why. Before relinking, see whether every customer failed this way at once, which suggests a cause on your side such as an archived workspace. Also ask Anthropic support, or your Anthropic account team if you have one, whether the customer's organization is suspended. A suspended customer stays linked, and you keep the refresh token because it works again once the suspension is over. Relinking is the remedy when the token expired or was already used, the connection ended, or its workspace was archived.

**Reason `lost`.** A lost network connection, a `5xx` or a timeout can indicate a fault at `auth.claude.com`, so protect the remaining connections. Pause the other customers' refreshes and try a single customer:

- New tokens: resume everyone else.
- `invalid_grant`: pick another customer and test again.
- Anything else: keep the pause and follow the handling for that result.